**Q: I'm not a designer at all. If Claude makes something with Moda and I don't like part of it, what can I do?**

You have two options, according to Moda's listing in the Claude marketplace. You can edit any element of the design directly yourself, or you can ask Claude to revise the whole design. A wrong word in a headline could be fixed by hand, for example, while a layout that misses the mark could go back to Claude for a full revision. The listing says "Every layer stays under your control, like Figma or Canva," and it adds "No design skills needed." Both the comparison with those two tools and the statement about skills are the listing's own claims.